**`grant_type=refresh_token` request parameters**

With `grant_type` set to `refresh_token`, the token endpoint of Claude Platform OAuth (beta) takes the current refresh token and the client authentication parameters:

```json
{
  "grant_type": "refresh_token",
  "refresh_token": "<current refresh token>",
  "client_id": "<client ID>",
  "client_assertion_type": "urn:ietf:params:oauth:client-assertion-type:jwt-bearer",
  "client_assertion": "<JWT from the identity provider>"
}
```

A `billing:attribution` connection, which bills a customer's Claude organization, must leave `scope` out of this request. Each refresh token works once, and the response supplies a new `refresh_token` that replaces the one sent.